**Risk detection check never ran on our self-hosted Claude Managed Agents server. I assumed troubleshooting only covers email delivery, so is there any help for this?**

That assumption is mistaken. Risk detection troubleshooting helps fix a check that didn't run as well as an email that didn't arrive. The guide is at https://platform.claude.com/docs/en/managed-agents/self-hosted/risk-detection/troubleshooting

A check is the review in which your server sends each new or changed session, along with the agent's setup, to Claude and receives findings back. Checks run daily, and you can start one immediately by clicking **Run check** in the console on your server. Keep two limits in mind while you investigate: some servers can't run risk detection at all, and checks skip very large sessions.